A student is about to handle her first prospective client, a man facing eviction who also mentioned a debt collector. She is afraid of missing an issue outside the housing law she has studied.

The `/client-intake` command in Claude for Law School Clinics, a plugin in Anthropic's anthropics/claude-for-legal repository, runs a structured intake with four parts: templates for the practice area, cross-area issue spotting, conflict flags and triage. Cross-area issue spotting is the part that speaks to her worry about problems beyond a single practice area.

The command has a stated limit: it doesn't decide whether to take the case. Like every output of the plugin, the intake result is a draft that she analyzes and her supervising attorney reviews.